An insurance-claims triage team asks for thirty days of Claude token data and receives exactly one record. The developer suspects that the response was cut short.

Nothing is missing. In the beta Usage and Cost Analytics API, a row stands for one combination of the dimensions that the request groups by. A request that sets neither `group_by[]` nor `time_bucket_width` has nothing to split on, so the response is a single row totalling the entire range.

To get more rows, the developer names the dimensions to split by. The Python SDK call below, which adds the required beta header, returns one row per pairing of model and service tier:

```python
client = anthropic.Anthropic()

rows = client.beta.organization.analytics.usage.list(
    starting_at="2026-09-01T00:00:00Z",
    ending_at="2026-10-01T00:00:00Z",
    group_by=["model", "service_tier"],
)
```

Removing the `group_by` line brings back the one-row total.